**48,038 installs in the Claude plugin marketplace**

An install count of 48,038 appeared on one listing in the Claude plugin marketplace. The plugin behind that figure lets Claude Code users create issues, update statuses and search workspaces in an issue tracker without leaving the terminal. It is the Linear plugin, the integration between Claude Code and Linear's issue tracking platform.